Before creating a Claude Managed Agents (beta) session that may launch workflow runs over hundreds of documents, decide how much it is allowed to spend. The decision can't wait, because a cap can't be added after the session exists. The limit covers the whole session, runs included, and is written in cents, so reading `"25000"` as $25,000 overstates it a hundredfold: the real figure is $250.00. This cap is the session budget, and its value goes in `max_list_cost.amount`.